**`vertex` profile for self-hosted Claude Managed Agents**

`vertex` is one of the `inference.provider` values that can answer model calls for a self-hosted Claude Managed Agents server. Its support breaks down this way:

- `web_search`: available once web tools are turned on.
- `web_fetch`: not supported. An agent that lists it runs without it, and no error is raised.
- Async tools: available.
- Fast mode: not available at all.

Support can also differ by model and region, so check the provider's own documentation as well.